A product manager at a logistics startup has been running her order-tracking assistant on Claude Opus 5.5. She wants to know whether the same model generation includes something quicker and cheaper that she could try alongside it.

Claude Sonnet 5.5 fits that description. It is the second model in Anthropic's Claude 5.5 family, and Anthropic presents it as a faster, lower-cost complement to Claude Opus 5.5. The two models belong to the same family, and Sonnet 5.5 is the member that Anthropic positions for speed and lower cost.

To try it, she asks her engineers to send requests with the model set to `claude-sonnet-5-5`. Claude Sonnet 5.5 is priced at $2 / $10 per million tokens, which gives her a figure for her comparison.